A Linux machine without virtualization set up can still send tasks to Claude, because those tasks execute in the cloud rather than locally. What such a machine lacks is the ability to have Claude run commands on the computer itself, which is the only thing virtualization is required for. This split applies to unified Claude in the Claude Desktop app for Linux, currently in beta.